**Group DMs in Claude Tag**

A group DM, meaning a Slack conversation among several people that includes Claude, is handled by Claude Tag the way a channel is. Claude Tag (Claude working in Slack, on Team and Enterprise plans) uses its own service accounts there. It has the workspace's and the organization's access, but not the access of any one channel, and the work bills to the organization. One case differs: if a member's own connectors serve that member's request, that work runs with their permissions and under their name.